**What a Claude Enterprise plugin contains and where it lives**

In the Plugins API, which is available to Claude Enterprise organizations only, a plugin is a package that extends Claude for the organization's members. A plugin can hold any combination of six kinds of component. One plugin might bundle a skill with an MCP server, while another holds only commands.

Three of the component types carry instructions. A skill is a set of instructions and files, and Claude loads it when a task calls for it. A command is a saved prompt that a member runs by typing `/` and then the command's name. An agent is a helper assistant that has instructions of its own, and Claude can hand part of a task to it.

The other three involve actions and tools. A hook is an action that runs automatically when an event occurs in a session, for example before Claude uses a tool. An MCP server uses the Model Context Protocol to connect Claude to tools and data in another system. A CLI is a command-line program that the plugin allows Claude to run.

Plugins are kept in marketplaces. A marketplace is a container of plugins, and it has two defining properties: an owner and a source. The organization owns its marketplaces, and each member can have personal marketplaces as well. A plugin's name is unique within its marketplace, so uniqueness is defined per container.

One organization-owned marketplace has a special role. The library marketplace has the source `manual`, which means that its plugins are uploaded, and it receives any upload that does not name a marketplace. It does not exist from the start: it is created when something is first uploaded to it.